**Breaking down Claude traffic by member**

The operator of a fitness-coaching app wants to see which members' chats produce which Claude API requests. Today the team cross-references timestamps against its own database.

OpenTelemetry baggage removes that step. Baggage is a set of key-value pairs carried in a request's W3C `baggage` header. When a request includes a `user.id` entry holding your end user's ID, the Claude API sets `user.id` on that request's API spans. The Anthropic SDK sends baggage whenever your application's propagator writes it.

Two limits apply. The value must be an opaque ID such as `4f2a`, because the API drops any `user.id` containing an email address to protect user privacy. And for an organization that has a HIPAA or FERPA data-handling restriction with Anthropic, the API does not set `user.id` at all.